**Cleaning up session directories on a self-hosted runner**

A Claude Code self-hosted runner keeps per-session directories under `<base-dir>/_sessions/`. An operator who wants those directories removed as each session finishes has to opt in, because the cleanup option shipped turned off. It arrived on September 10, 2026, in version 2.1.268, as a flag passed when starting the runner:

```
claude self-hosted-runner --remove-session-state
```

The option's name is `--remove-session-state`, and the deletion took place at the end of the session.